The date-window rules of Claude for Manufacturing's `data-consolidate` skill treat tabs differently when a user narrows a join to the date overlap. Activity tabs (`production_output`, `downtime_events`, `inspection_results`, `plan`, `operation_actuals`) are scoped to the overlap, and a row outside it is Class 7. Open commitments, meaning open `sales_orders` lines and open `production_work_orders`, are kept by status whatever their dates. A sales order line with only a promised date is never out of window for lacking an order date. Closed commitments count as activity, scoped by their own close or ship date.